**Q: I assumed the Medicaid drug datasets arrive with everything else in the bulk `SOURCES` fetch of the anthropics/healthcare fraud-detection skill, using the same catalog format as data.cms.gov. True?**

Neither part holds. The skill fetches Medicaid pharmacy and utilization data on demand, per detector, rather than through the bulk `SOURCES` list in `scripts/fetch-reference.js`. That data comes from data.medicaid.gov, which uses a DKAN catalog at `https://data.medicaid.gov/api/1/…`, whereas data.cms.gov uses a DCAT catalog. One thing does carry over: you still resolve a dataset by its title. The JSON that the DKAN catalog returns has a different shape from the DCAT one, according to the skill's REFERENCE-DATA.md.